For a warehouse shift-planning tool, a developer keeps a config file in which each job type names how hard Claude should work. She wants to validate the entries and sort them from lightest to heaviest, but she remembers only three names and guesses at the rest.

The setting is effort, which on Claude Platform controls how many tokens Claude spends on a response. From lowest to highest there are five levels:

```python
levels = ("low", "medium", "high", "xhigh", "max")
```

That tuple is not valid for every model. Levels differ by model, and `max` and `xhigh` are supported only by some; Anthropic's Effort documentation lists which. Her validator should therefore check entries per model. The same caution applies to an effort sweep, the test that sends one prompt at each level through `output_config={"effort": ...}`: any level that the chosen model lacks must be removed from the loop.